# Decision guide: manage Claude Tag Bundle repositories by API or in claude.ai?

Wherever a Claude Tag Bundle is attached in Slack, it can let Claude use GitHub repositories. You can set those repositories by hand in claude.ai, or read and replace them from your own systems with the Claude Tag API (beta, Claude Enterprise organizations only).

| Your situation | Choice |
|---|---|
| You need a one-time change | Edit the Bundle in claude.ai |
| You want a version-controlled list of the repositories Claude can use from Slack | Bundle repositories API |
| A pipeline grants or removes a team's repositories | Bundle repositories API |
| Claude should read a repository but not write to it | The Bundle's read-only list, `read_only_repositories` |

## What the API route requires

Automation needs the Bundle's `capp_` ID and an Enterprise Admin API key stored in `ANTHROPIC_API_KEY`. A job that only reports on the lists needs `read:claude_tag`. A job that reads and then changes them also needs `write:claude_tag`.

## What a stored list commits you to

An update is a replacement. Each list that you send overwrites the Bundle's matching list, and a list that you omit stays as it was. If a colleague adds a repository in claude.ai after your read, and your pipeline then sends a list without it, that repository is removed.

Names in version control also go stale. When a repository is renamed, another repository can take the former name, and sending that old name can grant access to the newcomer. Refresh the stored names from a new read before each update.